Average prompt length at a recruiting agency looks absurd: some "prompts" run to pages of formatting instructions that no recruiter typed. The developer computes the metric from Claude Enterprise session transcripts retrieved through the Compliance API, and the recruiters use skills in their desktop Cowork sessions.

Skill content is a likely cause. In local transcripts, which cover sessions on users' machines, skill content appears when the client sends it as message content, and it is not distinguished from other user text. The developer can't rely on a marker to filter it out, so the metric should be labeled as including skill text, or known skill wording can be matched and stripped in the agency's own code.

Remote transcripts, for sessions in the cloud, also include skill content. Both families are read with a Compliance Access Key carrying `read:compliance_user_data`.